A legal research assistant runs slow case-law searches in the background. After one turn, the app leaves Claude's response out of the conversation, and the handling rules for async tools call for changing the `user` message it sent last. The developer looks for a way to patch that message in the conversation the server is holding.

No request does that. The app uses a message thread, a Messages API beta that needs the `message-threads-2026-08-12` header on every request. A thread is append-only, and a later request can't change an earlier message. A continue request carries only the messages since the previous response.

The change happens on the application's side. Edit the last `user` message in your own copy of the conversation, then replay that edited conversation in a new thread: full `messages`, `system` and `tools`, plus `"thread": {"type": "create"}`. Continue afterward from the new response's `id`.